Two prototypes of a wedding planning assistant sit side by side. One calls the Messages API directly, and the other runs on Managed Agents. The assistant has grown to 150 tools for venues, caterers and guest lists, and the developer wants Claude to load only the few definitions that each request needs.

The tool search tool does this on Claude Platform: Claude searches a catalog of tools and loads the matches on demand. It works through the Messages API (`/v1/messages`) on every model, so model choice does not limit the decision. Managed Agents does not offer it, which means only the Messages API prototype can use it. That prototype adds the search tool to its `tools` array and marks the catalog tools with `defer_loading: true`, leaving the search tool itself non-deferred.

```json
{
  "type": "tool_search_tool_regex_20251119",
  "name": "tool_search_tool_regex"
}
```